**Lesson: from a tag key to an SDK report on chats and sessions**

This lesson prepares Python parameters for the Claude usage endpoint (beta header `analytics-usage-cost-2026-08-24`), reporting on a tag named `client` that members put on chats and sessions.

Begin with the key itself. List Project Tag Keys returns a field called `allow_on_chats_and_sessions` (java, php: `allowOnChatsAndSessions`; csharp, go: `AllowOnChatsAndSessions`). Members can add the tag to chats and sessions when it's `true`. The call takes an Enterprise Admin API key with the `read:project_tags` scope.

Next comes the filter. The SDK's `tags` parameter (`--tags` in the `ant` CLI; `Tags` in C# and Go) nests keys and their values under `claude_apps`:

```python
tags = {"claude_apps": {"client": ["acme", "globex"]}}
group_by = ["tags.claude_apps[client]", "claude_project_id"]
time_bucket_width = "1d"
```

Java and PHP spell the nesting key `claudeApps`, and C# and Go spell it `ClaudeApps`. The project tag rules for keys and values carry over: the two values combine with OR, values are case-sensitive, and a request can filter by at most 20 values. The SDK writes the filter into the URL, so `client`, `acme` and `globex` can appear in request logs.

Two edits to this code change which limits apply:

1. Setting `time_bucket_width` to `"1h"` breaks it. Grouping by `tags.claude_apps[<key>]` together with `claude_project_id` requires `1d` or no value. Setting the width at all makes `ending_at` required.
2. Appending another tag of either kind to `group_by` applies the limits for grouping with another dimension, so the range can't exceed 3 days. Project tags and chat and session tags share a limit of five tags, and neither kind counts toward the five dimensions.

Otherwise, the tag follows the grouping limits for a project tag.